An infrastructure engineer at a travel agency is planning two connectors for AI agents. One will be hosted remotely for many users, and the other will run on a colleague's own laptop. She has to choose how each one communicates with its client.

Anthropic's mcp-builder skill, in the anthropics/skills GitHub repository, recommends a transport for each kind of MCP (Model Context Protocol) server. For remote servers it recommends streamable HTTP using stateless JSON. The reason it gives is that this is simpler to scale and maintain than stateful sessions and streaming responses. For local servers it recommends stdio.

Her hosted connector would therefore use streamable HTTP with stateless JSON, and the one on the laptop would use stdio. Both mechanisms appear among the key pages of the MCP specification that the skill says to review.